Game developer Marcus wants Claude Code to try a risky rewrite of his physics loop while he keeps editing the same repository. He worries that the experiment will change files under his hands, so he has been copying the project folder manually before each attempt.

Claude Code can separate the edits for him. A fork is a subagent that inherits the whole conversation, which suits an experiment that needs everything discussed so far. When Claude spawns a fork through the Agent tool, it can pass this option:

```text
isolation: "worktree"
```

With it, the fork's file edits are written to a separate git worktree instead of Marcus's checkout. Claude supplies the option when it makes the Agent tool call, so Marcus asks Claude to try the rewrite in a fork with worktree isolation. Claude can start forks on its own while fork mode is on, as it is by default.